**Q: If only one qualified supplier turns up for a part, I take it the Claude for Manufacturing quote skill treats that as a serious finding in its own right?**

Yes. The supplier-quote-request skill tells Claude to flag it loudly if exactly one qualified supplier exists for a part, and says this finding is usually more important than the sourcing package it appeared in. The risk it describes is concrete: with a single qualified supplier, a quality problem at that supplier stops production, and there is no path around it. The skill treats sourcing an alternate supplier as insurance, and argues that the moment a plant discovers it needs that alternate is the moment it is too late to get one.